**A forbidden action or a skipped mandatory step in Claude Code**

If Claude Code takes an action that a repository never allows, or leaves out a step that is always required, rewording the prompt won't provide certainty. A prompt is read and interpreted by Claude, the model, so neither "never" nor "always" is assured by it. What does help is to enforce the rule through configuration, where Claude Code, the harness, applies it without leaving the choice to the model.